What does a Free plan include from Claude's September 16, 2026 update on designs, decks, and documents? The Design, Slides, and Docs templates are not part of it, because Anthropic released them in beta on paid plans. What Free users do have is Artifacts, which Anthropic states are on every plan, the Free plan among them.